**Q: Partial credit in the Claude Cookbook RAG end-to-end eval?**

There is none. In the Retrieval Augmented Generation (RAG) guide from July 2, 2024, a judge model checks each Generated Answer against a reference Correct Answer and returns true or false in `<is_correct>`. A partially correct answer is scored false.

Claude 3.5 Sonnet, the judge in the recorded run, failed answers for three kinds of problems. One was omitting a critical detail, such as leaving out the delays between streaming events for `tool_use` deltas. Another was replacing a required step with a different one, as when an answer named "build a strong input prompt" in place of reviewing Anthropic's test case guide. The third was describing a different access path, such as Anthropic's direct API when the question concerned Bedrock.